**Scoped permission rules such as `"Bash(npm test)"`**

A scoped permission rule in the Claude Agent SDK narrows a tool permission to something more specific than the entire tool. This rule is an example:

```
"Bash(npm test)"
```

`Bash` is the built-in tool that runs shell commands, scripts and git operations, and the rule auto-approves the specific command `npm test`. Other rule patterns exist in the permission rule syntax.